**How can I show a subagent's text live in Claude Managed Agents?**

*I've got a multi-agent session and my UI shows each subagent's output. I'd love to display the words as they're being written. Is that possible for one thread?*

It is, through event deltas, which preview text while the model is still generating it. Since July 22, 2026, the session thread event stream has accepted the `event_deltas[]` query parameter, the same one the session-level stream uses. The thread endpoint is:

```
GET /v1/sessions/{session_id}/threads/{thread_id}/stream
```

Add `event_deltas[]` to that request to preview the subagent's text as it is produced. Keep the scope in mind: each connection previews only the thread it is reading, so one thread's stream will not carry previews for other subagents.